**How to Work Through the Minimal Setup for the Zoom Meeting SDK on Electron**

The partner-built Zoom plugin in Anthropic's knowledge-work-plugins GitHub repository gives a five-step minimal setup checklist for integrating the Zoom Meeting SDK into an Electron app.

Before starting, confirm that three prerequisites are in place: an Electron and Node toolchain compatible with your chosen SDK package, a native build toolchain for Node addon compilation, and a backend endpoint for signing SDK JWTs (JSON Web Tokens).

Then follow the steps as the checklist numbers them:

1. Add the Meeting SDK Electron package together with its native artifacts.
2. Wire up the preload and main process APIs through which the SDK is invoked.
3. Implement a secure backend endpoint that generates JWTs.
4. Add app-level lifecycle handlers for init, auth and join.
5. Add structured logging around the SDK's callbacks and error codes.

Step 2 touches an area that the same guide covers again in its security baseline. Electron apps have a main process and a renderer process, and these communicate through IPC, short for inter-process communication. The baseline instructs developers to validate all IPC boundaries between the renderer and the main process. The word "all" is part of the rule, so while wiring the preload and main process APIs in step 2, apply validation at every boundary between those two processes, not only at some of them.